Stateless, as applied to the Claude API, has a practical meaning for the bash tool (`bash_20250124`) and the text editor tool (`text_editor_20250728`): the API does not hold a shell or a set of files between turns. Both tools are executed by the developer's application. That application therefore maintains the shell session for bash calls and the filesystem for text editor calls from one turn of the conversation to the next.